# Troubleshooting: a Workload Identity Federation token exchange fails on the Claude API

**Symptom.** A workload presents a signed JWT from its identity provider, expecting a short-lived Anthropic access token, and the exchange fails. The checks below concern the federation rule (`fdrl_...`), which binds an identity provider to a service account (`svac_...`), and the workspace the token is for.

**Check 1: Does the request name the right rule?** The client states which rule to use in the exchange request, and Anthropic tests the JWT against that rule alone. Rules are evaluated by ID with no implicit search, so another rule that would have matched is never tried as a fallback.

**Check 2: Does every matcher pass?** A rule may combine a `subject_prefix`, an exact `audience`, a `claims` map of exact values, and a Common Expression Language (CEL) `condition`. All configured matchers must pass, so one wrong audience rejects a JWT whose subject is correct. A rule also needs at least one of `subject_prefix`, `claims`, or `condition`.

**Check 3: Is `workspace_id` required?** A federated token belongs to exactly one workspace. When the rule is enabled for a single workspace, the token takes that one. When it is enabled for several workspaces or for all of them, the request has to set `workspace_id` to one of those, and the exchange fails otherwise.

**Check 4: Is the service account a member of that workspace?** Nonmembership fails the exchange. Service accounts belong to the organization's default workspace automatically, but each additional workspace requires adding the account as a member. Service account keys scoped to the organization are subject to the same requirement, so switching to one does not avoid it.

**After the exchange succeeds.** The token's traffic is subject to its workspace's rate limits and is attributed to that workspace's usage, just as an API key's traffic would be.